Growers use a crop-advice bot whose conversations the server holds between turns. Its recovery code reaches straight into nested keys of every failed response, and one day the handler itself crashes on a failure that lacks those keys.

The bot uses message threads (beta, `message-threads-2026-08-12`) on Claude's Messages API. Thread errors identify themselves in the error body at `error.details.error_code`, with values such as `thread_not_found`. In the Python SDK, catch `anthropic.APIStatusError` and read the code defensively, since `e.body` may not be a dict and any nested key may be absent:

```python
import anthropic

def error_code(e: anthropic.APIStatusError) -> object:
    body = e.body if isinstance(e.body, dict) else {}
    return ((body.get("error") or {}).get("details") or {}).get("error_code")
```

The function returns `None` when no code is present. The handler can then compare the result with the thread codes it recovers from and re-raise everything else.